**I'm brand new to Zoom RTMS. Is there a recommended order for learning it?**

Yes. The zoom-rtms skill, a reference skill for Zoom Realtime Media Streams (RTMS) in the partner-built Zoom plugin of the anthropics/knowledge-work-plugins GitHub repository, lays out six steps for newcomers:

1. Run the preflight checks in `RUNBOOK.md`.
2. Understand the architecture with `concepts/connection-architecture.md`.
3. Choose an approach, either the SDK (`examples/sdk-quickstart.md`) or manual WebSocket (`examples/manual-websocket.md`).
4. Understand the lifecycle with `concepts/lifecycle-flow.md`.
5. Configure media types using `references/media-types.md`.
6. Troubleshoot issues using `troubleshooting/common-issues.md`.

Preflight checks come before any reading on architecture, and troubleshooting comes last. At step three, the skill marks the SDK as the recommended choice.